**After migrating to a new S3 bucket, when can I get rid of the old one?**

*New objects are arriving in the new Enterprise Frontier Safeguards bucket, so I figured the old one can go today.*

It's too early. Whether you move to a new customer-owned Amazon S3 bucket or stop using one, Enterprise Frontier Safeguards (EFS, in beta) requires you to keep the old bucket, and Anthropic's access to it, until two conditions both hold:

- Everything in the bucket is past the retention period.
- The bucket is no longer listed under **Storage destinations** on the Data retention page in the Claude Console.

New Sealed Safety Data can also still go to the old bucket for a while after a move. Don't expect it to end up empty, either, because some objects stay in the bucket after that point.